**Worked reading: assertion axes in the clinical-note-extract sample consult**

Anthropic's clinical-note-extract skill (GitHub repository anthropics/healthcare) labels each extracted finding on three independent assertion axes, following the ConText/ShARe model. `presence` says whether a finding is present, absent or possible; `temporality` says whether it is current, historical or hypothetical; and `experiencer` says whether it belongs to the patient, a family_member or someone other. Missing values come back as explicit nulls with a reason.

The skill's own example file, `plugins/healthcare/skills/clinical-note-extract/assets/sample-note.md`, is a made-up COPD pulmonary consult labelled "SYNTHETIC SAMPLE — NOT A REAL PATIENT". Reading it section by section shows where each kind of statement sits.

1. The reason for consult gives "Progressive exertional dyspnea, known COPD."
2. The HPI (history of present illness) includes "Denies chest pain. Denies hemoptysis." These denials bear on `presence`. "Mother with emphysema" describes a relative, which is an `experiencer` question.
3. The PMH (past medical history) lists "Prior DVT (2015, completed anticoagulation)", a past condition that concerns `temporality`.
4. After the medication list, the pulmonary function test table gives pre- and post-bronchodilator values with percent predicted. Beneath it is "DLCO not performed — patient unable to tolerate", a case with no value to extract and a stated reason.
5. Following the interpretation, the assessment/plan contains "Rule out alpha-1 antitrypsin deficiency — send level", a diagnosis not yet confirmed, and "Monitor for pneumonia given ICS start; return if fever or purulent sputum", a conditional warning about something that has not happened.

Because the note is synthetic, its patient, its doctors (Dr. K. Alvarez and Dr. R. Ng) and its numbers describe no real person.